A warehouse supervisor tracks stock in Notion and wants a list of items with ten or fewer units left. He also wants to pull tickets whose automatically assigned ID is above 500.

According to the notion-api skill in Anthropic's claude-tag-plugins repository, a `number` property, whose value looks like `{number: 42}`, supports these filter conditions: `equals`, `does_not_equal`, `greater_than`, `less_than`, `greater_than_or_equal_to`, `less_than_or_equal_to`, `is_empty` and `is_not_empty`. "Ten or fewer" calls for `less_than_or_equal_to`, and `is_empty` finds rows where no count was entered.

The ticket ID is a `unique_id` property with the value `{unique_id: {prefix, number}}`. It uses number conditions too, so `greater_than` with 500 answers his second question. Each filter is keyed by the property's name and type and is sent to `POST /data_sources/{id}/query`.